Cache diagnostics carries qualified eligibility for zero data retention (ZDR), and restrictions apply to Covered Models. The feature, which compares consecutive Claude API requests to explain prompt cache misses, does not store your prompts or Claude's outputs. What it retains, briefly, is a fingerprint made of cryptographic hashes and token-count estimates, kept so that the next request can be compared against it. Fingerprints never include raw prompt content, are scoped to your organization and workspace, and serve no other purpose.